# Memo to investigators: how to describe a sender in your findings

When you write up a Safety Case that Anthropic sent us, you draw on flagged messages read through the Safety Cases API (beta). Each read gives the recorded sender in `actor`. Please state only what that field supports.

**Claude Platform, personal key or user sign-in.** You will see a `user_actor`. Cite the account's `user_id`, and add `email_address` when it has a value. A `null` address is normal: organizations with no parent organization always get `null`, and it can occur in others.

**Claude Platform, workspace key.** The type is `api_actor`. Write "sent with the key whose `api_key_id` is" and give the value.

**Claude Platform, service account.** The type is `service_account_actor`. Cite its `service_account_id`.

**Claude Platform on AWS.** The sender is a `federated_actor`. Cite `provider.signed_principal`, the IAM principal's ARN, which carries AWS's signature. If `subject` holds a role session's ARN, note in your findings that the caller might have chosen the session name.

**Messages from Claude Managed Agents sessions on Claude Platform.** Include the session's ID so that a colleague can find the session. It is available in `details.content`, the part of the read that holds the stored request and response, and you read it there the same way as from a Transcript file. Some flagged messages from those sessions return a 404 error when read. For those, open the Transcript file in the workspace's Case bucket and take the session ID from it.